Vending machines across a university campus send tiny restock questions to Claude Haiku 4.5, each with an inventory function attached. The messages are so short that the fixed per-request overhead stands out, and the operator asks whether moving to Claude Haiku 5.5 would shrink it.

That overhead includes the system prompt that the Claude API adds automatically to enable tool use whenever at least one tool is provided. On Claude Haiku 4.5 it takes 496 tokens when `tool_choice` is `auto` or `none`, and 588 when it is `any` or `tool`. Claude Haiku 5.5 needs 286 and 406 for the same settings.

The move saves 210 system prompt tokens per request under `auto` or `none`, and 182 under `any` or `tool`. Tool definitions and `tool_use` and `tool_result` blocks are extra, and a cost comparison also needs each model's current price.